**Recording the subject and standard of an English language arts lesson**

To identify a lesson as English language arts and tie it to its standard, Claude is instructed to fill three fields in `lesson.json`. The CCSS-ELA standard is copied verbatim into `shared.standard_code` and `shared.standard_text`, and `shared.subject` receives this value:

```
"ELA"
```

These entries belong to a larger job of registering the lesson's content under `shared` and composing `documents[]`. Anthropic's `k12-lesson-plan-creation` skill assigns that job to Step 5 (Output) of its SKILL.md.